**Q: To dedupe search results for my Claude API agent, I replace repeated passages with "already shown above", and I plan to clean up old results in the history too. Sound reasonable?**

Both parts need changing. A pointer such as "already shown above" is risky, because the model may search again or drop facts that it needed. For repeats inside one search result, print each passage once, tag it with the queries that returned it, and keep its citation label.

Leave results from earlier turns exactly as they are, and limit deduplication to the result you are about to return. On models that run the preserved-thinking check, which compares the conversation as sent, a client-side trim of the history counts as an edit.